# Reference: environment variables affected by Claude Code 2.1.352

Each entry below describes a change from the December 17, 2026 release.

### `CLAUDE_CONFIG_DIR`
A leading `~` in this value is not expanded, with the result that every project ends up with a config folder of its own. Claude Code began warning about this at startup.

### `OTEL_LOG_TOOL_NAMES`
New in this version. It adds MCP, skill and plugin names to OpenTelemetry data, specifically to tool events, `skill_activated` events and `plugin_loaded` events. Tool inputs are not included.

### `ANTHROPIC_DEFAULT_OPUS_MODEL` and `ANTHROPIC_DEFAULT_SONNET_MODEL`
Defaults for the Claude apps gateway were updated, and these two variables keep you on an older Opus or Sonnet. Behind such a gateway, `/model` was improved to display the gateway's own Opus, Sonnet and Haiku versions.

### `USE_BUILTIN_RIPGREP`
On Windows, the Grep and Glob tools became faster by reusing a single search process, and this included Bedrock, Vertex and Foundry. Opting out takes two things: `rg` must be on `PATH`, and the variable must be zero.

```
USE_BUILTIN_RIPGREP=0
```

### `NODE_USE_ENV_PROXY`
Inside the macOS and Linux sandbox, Node's `fetch` and `https` may fail to reach a host that is allowed. Claude is then told to retry with the value below, which sandbox auto-allow came to accept in this release.

```
NODE_USE_ENV_PROXY=1
```